**The `description` of a research worker**

The `description` parameter of `client.beta.agents.create` in Claude Managed Agents (beta) can say what a worker agent is and how to brief it. A worker is an agent that a coordinator delegates to within one multiagent session. In this Python example, the first sentence characterizes the agent and the second states what to hand it and what comes back:

```python
worker = client.beta.agents.create(
    name="Web researcher",
    description="Fast, low-cost, read-only researcher. Give it one well-scoped question; it searches, reads, and reports findings with sources.",
    model="claude-haiku-5-5",
)
```